**Naming and lifecycle of MCP servers in Claude Code plugins**

A Claude Code plugin can declare an MCP server, which gives Claude tools from an external system. This `.mcp.json`, saved at the root of a plugin named `my-plugin`, declares one server:

```json
{
  "mcpServers": {
    "db": {
      "command": "node",
      "args": ["${CLAUDE_PLUGIN_ROOT}/server.js"]
    }
  }
}
```

Claude Code derives two kinds of names from this declaration, and they use different separators.

The server name follows the pattern `plugin:<plugin>:<server>`, with colons. The server above is listed in `/mcp` as `plugin:my-plugin:db`, and an `mcp_tool` hook refers to it by that same string.

Each tool name follows the pattern `mcp__plugin_<plugin>_<server>__<tool>`, with underscores. If the `db` server exposes a tool called `query`, its full name is `mcp__plugin_my-plugin_db__query`. Permission rules and hook matchers take this form.

Path variables such as `${CLAUDE_PLUGIN_ROOT}` are substituted in three fields of the server's configuration: `command`, `args`, and `env`. An element of `args` needs no extra quoting, because Claude Code passes each element as exactly one argument.

Reloading treats each server according to what happened to its configuration. When the user runs `/reload-plugins` and the reload applies, there are three outcomes:

- A server whose configuration is the same as before keeps its existing connection.
- A server whose configuration changed reconnects.
- A server that was removed disconnects.